**A colleague told me the `/brief` skill is meant to raise notification deadlines even when a data breach is only suspected. True?**

That's correct. The `/brief` skill in Anthropic's legal plugin words the instruction for incident briefs as follows: "If the incident may involve a data breach, flag applicable notification deadlines (e.g., 72 hours for GDPR)". The condition is that the incident *may* involve a breach, so confirmation is not required before Claude is to flag the deadlines.

The 72 hours for GDPR is given as an example; the instruction covers whichever notification deadlines are applicable. The skill does not provide legal advice, and it says qualified legal professionals should review a briefing before it is relied upon.